Kapture Browser Automation, a Claude marketplace plugin that controls web browsers through the Model Context Protocol, lists several key features for acting in a browser. It can navigate and control browser tabs. On a page, it can click, hover and otherwise interact with elements. The plugin is also able to fill forms and input fields.